# Tracing how Claude Code picks a region on Agent Platform

Claude Code on Google Cloud's Agent Platform (formerly Vertex AI) reads its location from two kinds of variables. `CLOUD_ML_REGION` is the general setting. The `VERTEX_REGION_CLAUDE_*` variables, which exist for most model versions, override it for a single model.

**Case 1: global with overrides**

```bash
export CLAUDE_CODE_USE_VERTEX=1
export CLOUD_ML_REGION=global
export ANTHROPIC_VERTEX_PROJECT_ID=YOUR-PROJECT-ID
export VERTEX_REGION_CLAUDE_HAIKU_4_5=us-east5
export VERTEX_REGION_CLAUDE_4_6_SONNET=europe-west1
```

The first three lines enable the integration and select the location and project. The last two assign `us-east5` to Claude Haiku 4.5 and `europe-west1` to Claude Sonnet 4.6. Such overrides are meant for models that don't support global endpoints, and Model Garden tells you which models are global and which are regional only.

**Case 2: a malformed override**

```bash
export CLOUD_ML_REGION=global
export VERTEX_REGION_CLAUDE_HAIKU_4_5="locations/us-east5"
```

The slash means that the value isn't shaped like a region or location name, so Claude Code treats the variable as unset. A dot or a space has the same effect. The fallback goes first to the variable named in this variable's row of the environment variables reference, if the row names one, and otherwise to `CLOUD_ML_REGION`, which is `global` here.

**Case 3: a malformed general setting**

```bash
export CLOUD_ML_REGION="us east5"
```

Because of the space, this value also counts as unset. The fallback for `CLOUD_ML_REGION` is `us-east5`.

None of these variables takes a URL. A custom endpoint or gateway address belongs in the optional `ANTHROPIC_VERTEX_BASE_URL`, for example `https://aiplatform.googleapis.com/v1`.